# Comparing by_asset and by_wallet inventory rules in the TRES Finance ERP skill

The `tres-erp-rule-suggestions` skill, part of the TRES Finance plugin for Claude Code, helps crypto organizations on Tres Finance build ERP rules that map transactions to accounts in their chart of accounts. The organization's cost basis mode, either by_asset or by_wallet, decides how inventory rules are conditioned. An inventory rule is one that sets the `inventory_account` field.

| Question | by_asset mode | by_wallet mode |
|---|---|---|
| Primary condition | `asset_class` | `wallet` |
| Second condition | No wallet conditions needed | Optionally `asset_class` |
| Fallback | The DEFAULT rule's generic account | A catch-all rule per wallet |
| Fee and gain/loss rules | Global, per-asset or per-wallet-group | Typically per-wallet |

In by_asset mode, each significant asset class gets its own rule, and low-volume assets fall back to the generic `inventory_account` set by the DEFAULT rule:

```
asset_class=Ether → inventory_account=<ETH account>
```

Several wallets that hold the same asset therefore share one inventory account, an arrangement that matches the cost basis pool.

In by_wallet mode, `asset_class` is added when a wallet holds several asset types that belong in different accounts. The skill gives two patterns:

```
wallet=0x... + asset_class=Ether → inventory_account=<ETH account>
wallet=0x... → inventory_account=<default for this wallet>
```

The mode also shapes fee and gain/loss rules. Under by_asset, they may have no conditions at all, or be set per asset or per wallet group, depending on how the chart of accounts is structured, and the skill tells Claude to ask the user which applies. Under by_wallet, a wallet condition usually carries all three fields:

```
wallet=0x... → fee_account, gain_account, loss_account
```